**The re-store loop**

The re-store loop stores every Agent Sandbox object as `v1beta1` during the self-hosted Claude Managed Agents move on GKE. Other applications that use Agent Sandbox migrate their objects before it runs.

```bash
for type in sandboxes.agents.x-k8s.io sandboxclaims.extensions.agents.x-k8s.io \
  sandboxtemplates.extensions.agents.x-k8s.io \
  sandboxwarmpools.extensions.agents.x-k8s.io; do
  kubectl get "$type" -A \
    -o jsonpath='{range .items[*]}{.metadata.namespace} {.metadata.name}{"\n"}{end}' |
    while read -r namespace name; do
      kubectl -n "$namespace" patch "$type" "$name" --type=merge -p '{}'
    done
done
```

It walks four types in all namespaces and sends each object an empty merge patch. Resolve whatever caused a refused patch, and rerun until each output line ends in `patched (no change)`.